# Comparing `type`, `key` and `hold_key` in the Claude beta browser toolset

Three keyboard actions belong to the browser toolset of the Claude beta Messages API. They differ in what they send and in how long a key stays down.

| Action | What it does | What it is given |
|---|---|---|
| `type` | Types a literal string at the current focus | A `text` string and an optional `tab_id` |
| `key` | Presses a key or key chord | Key names, joined by "+" or separated by spaces |
| `hold_key` | Holds a key or chord down for a duration, then releases it | The key names and "+" syntax of `key` |

A chord is a key combined with modifiers. In `key`, the plus sign forms the chord, as in "ctrl+a" or "cmd+shift+p". A space means something else: it puts presses in sequence, so "Backspace Backspace Delete" is three presses in a row. Common names such as "Return", "Tab", "Escape" and "BackSpace" are supported.

The `type` action handles its input as literal text, entered wherever the focus currently sits. When its `tab_id` is omitted, it acts on the active tab.

Time is what separates `hold_key` from `key`. The names and chords are written the same way, but `hold_key` keeps the key down until the duration has passed.

One mouse action is related to this text work. A `triple_click` call (input type `BetaBrowserTripleClickInput`) left-clicks three times at a viewport coordinate or on an element given by reference, and this typically selects a line or paragraph. Its config overrides are held in `BetaBrowserTripleClickConfig`.